A hotel chain's developer plans to break one guest assistant into separate agents for bookings, billing and room service, but many guest requests touch two of those at once. Before committing, she asks what could go wrong. Anthropic's January 23, 2026 article "Building multi-agent systems: When and how to use them" names two costs of specialization.

One is routing complexity. The orchestrator, the agent that delegates to specialists, must classify each request correctly and send it to the right agent, and misrouting leads to poor results. The other is upkeep, since several specialized agents increase prompt maintenance overhead. Anthropic says specialization works best when domains are clearly separable and routing decisions are unambiguous. Requests that straddle bookings and billing do not meet that condition well, so she should test how cleanly her categories divide before splitting the assistant.